**Zero data retention and HIPAA readiness**

A zero data retention (ZDR) arrangement keeps an organization on Claude Models on Google Cloud (Anthropic managed) from enabling HIPAA readiness in the Claude Console, because Console enablement needs an organization without ZDR. The path for such a customer is to set up a separate organization in another Google Cloud project. Active negotiated pricing with Anthropic is required for that separate organization as well.